# Two engineers plan a fallback credit retry

Priya and Tom maintain a research agent on the Claude API that uses server tools. They are adding fallback credit, the beta whose token lets a refused request move to another model without paying to cache the conversation twice.

**Tom:** I'd pick `best_effort` as the redemption mode. If the token check fails or redemption is unavailable, the retry is still served at the normal price.

**Priya:** And `strict` gives a 400 error with nothing billed for the failed check, and a 529 error when redemption is unavailable. My concern is the tools. When the token has to continue the response and our retry doesn't, `strict` stops us with a 400. `best_effort` serves the retry, and we pay for the server tools again.

**Tom:** Would we notice?

**Priya:** The `reason` would be `continuation_only`, meaning server tools ran and we didn't continue the response. Adding the refused `content` fixes it within the 5 minutes.

**Tom:** What other mistakes in the request are fixable?

**Priya:** `body_mismatch` means a field, message or beta isn't what the refused request had. We restore it, or leave out the assistant message we added. `variant_fields_present` means the fallback model doesn't accept some settings, and we remove whatever `remove_to_redeem` lists.

**Tom:** Some of our traffic uses message threads. Can I put the token on a continue request?

**Priya:** No, a continue request can't redeem it. Use a request that creates a thread or one that uses no thread, and include the entire conversation plus the `system` and `tools` in effect. Those tokens are single-use, and a failure like a timeout can spend one without telling us.